**Worked example: code changes across repositories in a Claude project**

Anthropic's redesigned Claude projects, announced in beta for Team and Enterprise plans on November 30, 2026, let a developer run several pieces of work from one conversation. This walkthrough follows two coding uses that Anthropic gives as examples.

**A lint config update.** A developer creates a project from the Code tab and asks Claude to bring every service up to a new lint config. Claude runs one thread, a separate line of work within the project, for each repository. Each thread has its own pull request, and the threads run in parallel.

**A migration.** The developer asks Claude to move an app off a deprecated library. Claude splits the job into threads that follow the project's instructions, which every new thread starts from. When a new bug turns up, it goes into the same conversation. Claude sorts each ask or fix into its own thread, and the developer sees in one place what is finished and what needs attention.

**Stepping away.** If the threads are cloud threads, they keep working after the developer closes the laptop. Cloud threads also draw on the project's memory, so a decision made earlier is already known to them.

**What it costs.** Because this project was created from the Code tab, its use is billed as Claude Code; a project created from the Chat tab is billed as Cowork instead. Prices are unchanged on Team and Enterprise, but a project uses plan limits faster than a single chat.